For Claude Platform on AWS, 11 models support the browser use tool via the Messages API: Claude Fable 5.2, 5.1, and 5; Claude Opus 5.6, 5.5, 5, and 4.8; Claude Sonnet 5.6, 5.5, and 5; and Claude Haiku 5.5. The tool lets Claude read and operate webpages in a browser that your application runs. This set matches the Amazon Bedrock (bedrock-runtime) set except that Claude Mythos 5.2 and Claude Mythos 5.1 are missing.